Moving a workload from the first-party Claude API to an Anthropic-processed offering on AWS or Google Cloud leaves the data retention policy unchanged. Zero data retention (Legacy ZDR) can be obtained on both, but it has to be requested, and the Anthropic account team enables it separately for each organization. The two offerings are named Claude Platform on AWS and Claude Models on Google Cloud (Anthropic managed). They should not be confused with Amazon Bedrock or Claude Models on Google Cloud (Google managed), where the cloud provider is the data processor and that provider's own retention documentation applies.